**I keep seeing Padlet in the Claude marketplace. What actually is it, and who uses it?**

Padlet is a visual board platform. Teachers, students, and teams use it to collect, organize, and share content on collaborative boards, and each of those boards is itself called a padlet. So "Padlet" with a capital letter names the platform, while "a padlet" is one shared board inside it. The entry you saw in the Claude marketplace is the Padlet connector, which lets someone work with their own padlets from a conversation with Claude.